SEP-2640, the Skills Extension proposal for the Model Context Protocol (MCP), was created on 2026-04-23 and has Final status. It serves Agent Skills over MCP by exposing each file in a skill directory as a separate MCP resource. A skill is a directory of files, at minimum a `SKILL.md`, that gives an agent structured workflow instructions. Servers SHOULD address these files under the `skill://` URI scheme, in this form:

```
skill://<skill-path>/<file-path>
```

The SEP is kept as a historical record of the design as accepted, so the current MCP specification holds the authoritative requirements.